A Claude turn that stopped in one workspace cannot be continued from a different workspace with the same resumption token, because only the receiving organization and workspace may use it. On Amazon Bedrock, across `bedrock-runtime` and `bedrock-mantle`, the boundary is drawn by the AWS account instead. Moving to another platform is also ruled out for an `available_on_other_model` token, which is platform-bound. These limits define token scope in the Resumable Messages beta.